Guessing a package from a class name goes wrong in one case of the Claude Managed Agents (beta) Java imports. Creating an agent and its toolset draws on `com.anthropic.models.beta.agents`, home of `AgentCreateParams`, `BetaManagedAgentsAgentToolset20260401Params` and `BetaManagedAgentsAgentToolsetDefaultConfigParams`. Creating a session draws on `com.anthropic.models.beta.sessions`, which provides `SessionCreateParams`. The class that passes an agent's ID and version to a session sounds like a member of the first group but sits in the second, and it is `BetaManagedAgentsAgentParams`.

```java
import com.anthropic.models.beta.sessions.BetaManagedAgentsAgentParams;
```